A breakdown that has been diagnosed carries through to the plant's next morning report. The downtime record produced by `breakdown-diagnosis` is folded, untransformed, into the report's downtime log and its exceptions. In Anthropic's Claude for Manufacturing plugin this hand-off is Chain 4, "Breakdown to next report", and the folding happens at Step 7 of the chain's second skill, `daily-production-report`.